**Q: Since auto mode in Claude Code has a reviewer model looking at what Claude does, I can count on it to catch bugs too, yes?**

No. The reviewer in Claude Code's Auto permission mode, called the classifier, evaluates intent and not correctness. It asks whether an action escalates beyond what you requested. Whether the code works is outside what it checks.

Say you ask Claude to refactor authentication and the result is broken authentication. The classifier lets that through, since the edit stays within your request and broken code doesn't count as dangerous. To catch failures like that, add a separate correctness check: a stop hook that runs your tests once Claude finishes.